"A firm working across 44 countries generates hundreds of one-off questions a month that no one will ever build a feature for," according to co-founder and CTO Stefan Mandaric, whose firm has Claude Tag answer them from Slack history in linked threads. Searches of up to 30 minutes gave way to answers in less than two, and a roughly hour-long end-of-shift update became a five-minute edit of a draft built from the day's threads. From paralegals to the CEO, staff go to Claude first at this law firm, Moritz.